**Passing several values in one Claude for Government analytics request**

To ask for Claude Desktop and Claude for Microsoft 365 usage together, write the filter once per value:

```
products[]=desktop&products[]=m365
```

Repetition works the same way for every parameter of the Claude for Government Analytics API (beta) that has `[]` at the end of its name. Those square brackets are something curl would otherwise interpret itself, and the option that stops it from doing so is `--globoff`.